**Allowlisting tools in Claude Managed Agents**

*I only need three of the built-in tools. I thought the only approach was disabling the other five individually. True?*

No, you can flip the baseline. In Claude Managed Agents (beta), `agent_toolset_20260401` accepts a `default_config` object that applies to every tool in the set, and per-tool `configs` entries take precedence over it. Turn everything off there, then enable what you want:

```json
{
  "type": "agent_toolset_20260401",
  "default_config": { "enabled": false },
  "configs": [
    { "name": "bash", "enabled": true },
    { "name": "read", "enabled": true },
    { "name": "write", "enabled": true }
  ]
}
```

With this configuration `bash`, `read` and `write` are on, and the remaining five built-in tools are off.